`customer-bucket-setup.yaml` is the AWS CloudFormation template behind Amazon S3 storage for Enterprise Frontier Safeguards (EFS) on Claude Platform. One deployment creates a single bucket for retained data, transcripts and review files, the KMS key that encrypts the bucket, and seven IAM roles that Anthropic assumes. Anthropic publishes a copy in its documentation for reading only. That copy has `o-xxxxxxxxxx` where Anthropic's AWS organization ID belongs, so it must not be deployed. The deployable file comes from the Claude Console.